The RSVPify connector for Claude can automate manual actions. Its Claude marketplace listing gives this example prompt: "For every new registrant, tag them by company from their email domain, tag anyone whose title contains CEO, CFO, or Founder as C-Suite, tag dietary restrictions from the intake question, and flag anyone from our top 20 accounts as VIP." Four rules are applied to each new registrant in that one request.